The `Dockerfile` in the NVIDIA OpenShell quickstart for Claude Managed Agents (in `anthropics/claude-quickstarts`) defines the sandbox image in which the agent's tool calls execute. To adapt the quickstart for your own agent, add any tools it needs to this file as packages. One line must survive every edit:

```
USER sandbox
```

OpenShell, the open source runtime that confines each sandbox, refuses to run a workload as root, which is the reason the line cannot be dropped.